**Lowering effort does not unlock a no-thinking mode on Opus 5.6, Sonnet 5.6 or Opus 5.5**

Suppose a Messages API request to Claude Sonnet 5.6 tries to skip thinking and comes back with a 400. Retrying at a lower effort level changes nothing, since Sonnet 5.6, Opus 5.6 and Opus 5.5 think on every request and reject the attempt at all effort levels. Swapping in a thinking budget earns a 400 as well. The setting at fault is `"thinking": {"type": "disabled"}`. Removing the `thinking` field fixes the request, and so does sending `{"type": "adaptive"}`, which means the same thing on these models.